**When an Agent SDK app is refused messages from sessions with another config directory**

An Agent SDK app running on macOS or Linux may not get cross-session messages sent by Claude Code sessions that use a different config directory. From Claude Code v2.1.349 onward, those messages can be refused if the app both defines `CLAUDE_CONFIG_DIR` and leaves out the `user` setting source. Provided you trust every session that can message the app, the fix is to pass this value of `crossSessionInbound` through the SDK's `settings` option:

```json
{
  "crossSessionInbound": "accept"
}
```